**Reference: the three platforms where Claude takes base64 images only**

An image reaches Claude in the Messages API as an `image` content block with a source. That source can be base64-encoded data inside the request body, a URL, or a `file_id` from the Files API. Three platforms narrow the choice to base64. All three still offer vision on all models.

| Platform (Messages API) | Models | Image sources | Per-image note | Request size note |
| --- | --- | --- | --- | --- |
| Amazon Bedrock | All | Base64 only | 5 MB (base64-encoded) | Lower total request size |
| Amazon Bedrock (bedrock-runtime) | All | Base64 only | 5 MB (base64-encoded) | Lower total request size |
| Claude Models on Google Cloud (Google managed) | All | Base64 only | See below | Lower limit than the Claude API's |

**The two Bedrock rows match.** For Messages API requests, Amazon Bedrock and Amazon Bedrock (bedrock-runtime) set the same terms. The 5 MB figure describes the image in its base64-encoded form, so the encoded data is the thing to measure. Because the whole request also has a lower ceiling, the combined size of several images matters in addition to the size of each one.

**The Google managed row has two conditions.** Sources must be base64, and the request size limit is below the one on the Claude API. The 5 MB per-image figure is stated for the Bedrock platforms and should not be assumed here.

**Platforms outside the table.** No base64-only restriction is listed for the Claude API, Claude Platform on AWS, Claude Models on Google Cloud (Anthropic managed), or Microsoft Foundry. The full platform name is therefore what decides the matter, since AWS and Google Cloud each host an offering with the restriction and an offering without it.